A freelance programmer spends much of each session restating her goal to a coding assistant and then double-checking everything it produced. She wants to know whether anyone has gotten past that. Nate Schmidt, an engineer at Cursor, reported that he did when using Claude Fable 5 on his own engineering workflows and personal tests. Per Anthropic's July 2026 customer story, he stopped having to repeat his goals, and reminding the model of context, spelling out the solution and auditing the results were no longer necessary. He said: "I don't feel like I have to bootstrap Claude Fable 5 to understand the world I exist in and the problem I'm trying to solve. The model just has a sense of it out-of-the-box." This is Schmidt's account of his own experience.